Getting a second review of a risk decision and getting follow-up on a failing control take nearly the same Security posture query. Over stored Compliance API Activity Feed activities, this one finds security controls that someone attested as Failed:

```sql
type == "org_security_control_attestation_updated"
AND status == "control_failed"
AND actor.type != "system_actor"
```

For decisions to accept the risk of leaving a control unmet, keep the type and actor conditions as they are and change only the status test, to `status == "accepted_risk"`.